"The output file exists on disk" is what done should mean in the work queue of an AI code migration, a queue that ought to be mechanical and resumable. Human effort belongs early in the project. Writing the translation rulebook and stress-testing it take the most time, and the later stages consist mostly of queues burning down. Both recommendations are best practices from Anthropic's guide to large-scale migrations with Claude Code, published July 16, 2026.